A manufacturer deploys everything through Microsoft Foundry (hosted on Azure). Its maintenance assistant pulls a sensor reading, and what it should query next depends on whether that reading looks abnormal. The developer must pick a model that can reconsider its plan midway.

Interleaved thinking lets Claude reason about a tool's result before it makes the next call or answers. On Microsoft Foundry (hosted on Azure), seven models have it available through the Messages API: Claude Opus 5.5, Claude Opus 5, Claude Opus 4.8, Claude Sonnet 5.6, Claude Sonnet 5.5, Claude Sonnet 5 and Claude Haiku 5.5.

Any of the seven can serve the maintenance assistant. On these models interleaved thinking comes as part of adaptive thinking and is on by default in the Messages API, with no beta header required.